**From a session ID to a subagent's streaming text in two Python calls**

Holding only a multiagent session in Claude Managed Agents (beta), a Python program must first learn which thread belongs to a subagent and then connect to that thread, since the session-level stream does not preview children. Listing uses `client.beta.sessions.threads.list`, filtered to threads that have a parent. Connecting uses `client.beta.sessions.threads.events.stream` as a context manager, with `event_deltas=["agent.message"]` requesting incremental text.

```python
child_thread = next(
    thread
    for thread in client.beta.sessions.threads.list(session.id)
    if thread.parent_thread_id is not None
)
with client.beta.sessions.threads.events.stream(
    child_thread.id, session_id=session.id, event_deltas=["agent.message"]
) as stream:
    for event in stream:
        match event.type:
            case "event_delta":
                print(event.delta.content.text, end="")
            case "session.thread_status_idle":
                break
```